The **Desktop usage** page in the Enterprise Admin Console shows Claude Desktop sessions and tokens for an organization's members, under **Organization settings > Desktop 3P > Desktop usage**. It keeps counting the activity of people who have been removed from the organization. A removed user's counts stay in the organization's totals, but the page displays them without a name or email, so they no longer carry the identifying details shown for current members.